An operations director at a mid-sized logistics firm has been asked to find out, in one sitting, what her company can get to extend its use of Claude. Some colleagues want Claude connected to their existing tools, others want finished software, and the board wants outside help with rollout.

The Claude Marketplace, at claude.com/marketplace, is arranged around exactly those three needs. Its first part, "Add plugins," is for connecting apps, data and tools to Claude. The second, "Buy agents and products," is for purchasing Claude-powered software from Anthropic's partners. The third, "Scale with service partners," is for bringing in certified experts who help implement and scale Claude. She can sort each colleague's request into add, buy or scale and browse the matching part of the marketplace.